The library design rules in `CLAUDE.md`, in Anthropic's `anthropic-sdk-rust` repository, separate what an SDK copies from the other SDKs and what it takes from its own language. Behavior matches the other SDKs: helper and option names, defaults, wire values, retry rules, credential precedence and environment variables. Structure, naming style and API shape come from the language. A divergence is written in the PR (pull request) description and not in a code comment.